**Q: If `onUserVideoStatusChanged` fires for a remote user in the Zoom Video SDK, can I assume their camera just came on and subscribe right away?**

No. The Windows Canvas API example in the Zoom plugin for Claude, part of Anthropic's knowledge-work-plugins repository, checks the status first and handles both directions. For each remote user it reads a `ZoomVideoSDKVideoStatus` with `user->GetVideoPipe()->getVideoStatus()`. When `status.isOn` is true it subscribes to that user. Otherwise the video has been turned off, and it unsubscribes:

```cpp
ZoomVideoSDKVideoStatus status = user->GetVideoPipe()->getVideoStatus();
if (status.isOn) {
    // NOW it's safe to subscribe
    SubscribeToUser(user);
} else {
    // Video turned off - unsubscribe
    UnsubscribeFromUser(user);
}
```

`SubscribeToUser` and `UnsubscribeFromUser` are methods that the example declares in its `VideoCanvasManager` class.